Researchers being able to truly converse with their datasets, for the first time, is the change one customer reports on the Claude healthcare page. She named three results: treatment patterns can be scrutinized, real-world disease trajectories can be understood, and novel insights that were previously out of reach can be generated. The researchers work at Flatiron Health, and the claim comes from Allison Candido, the company's Chief Technology Officer.